A recipe-sharing site collects a few thousand reader comments each day. Comments appear only after a nightly review, so nobody is waiting on an instant verdict. The developer currently sends each comment to the Claude API in its own request and wants a smaller bill.

When real-time moderation isn't necessary, moderating messages in batches reduces costs. The technique is to include multiple messages within one prompt's context and ask Claude to assess which of them should be moderated. For the recipe site, that means gathering a group of the day's comments, placing them together in a single prompt alongside the list of unsafe content categories, and requesting the ones that violate a category.

The deciding condition is timing. Batching suits this site because its comments can wait until the nightly run.